**PAR from a native app, confidential client, Sign in with Claude. Possible?**

Not from the app. A pushed authorization request (PAR) sends the authorization values to `auth.claude.com` ahead of time, so that the browser carries only your client ID and a short-lived `request_uri`. For a confidential client, that request needs the client assertion, a short-lived JSON Web Token from your identity provider, and an app on the user's device doesn't hold it.

So when a confidential client starts Sign in with Claude (a beta service) in such an app, it puts the values in the authorization URL and opens that URL in a browser. The app still creates and stores `state`, `nonce` and the code verifier itself.